Two phone screens is the measure of whether an oncall handoff report has grown too long; a report that overflows them is taken to contain something that is not carrying its weight. Within that space go at most five sections, namely TL;DR, Open items, Incidents, Alerts and pages, and Notes for next oncall, and some drop out when the window being reported on was quiet. Both the length test and the five-part structure come from the template that the claude-tag-oncall plugin from Anthropic ships with its `oncall-handoff` skill.